`CLAUDE_CONFIG_DIR` gives the Claude apps gateway the writable state directory it needs inside a container. The gateway can run as any user, but minimal container images have no writable home directory. Operators therefore point the variable at a path the process can write to, for example:

```bash
CLAUDE_CONFIG_DIR=/tmp/.claude
```